**Q: For Zoom WebSocket join events, am I right that the person's name and email are nested one level down rather than sitting next to the meeting ID?**

Yes, that matches the sample in the partner-built Zoom plugin for Claude. The event `meeting.participant_joined` is triggered when a participant joins a meeting, and the plugin's WebSockets event reference puts the person's details in a `participant` object nested inside `payload.object`:

```json
"object": {
  "id": 1234567890,
  "uuid": "abcdefgh-1234-5678-abcd-1234567890ab",
  "host_id": "xyz789",
  "participant": {
    "id": "participant123",
    "user_id": "user456",
    "user_name": "John Doe",
    "email": "john@example.com",
    "join_time": "2024-01-25T10:02:00Z"
  }
}
```

The sample's `participant` has five fields: `id`, `user_id`, `user_name`, `email` and `join_time`. Note that `id` appears at both levels, once for the meeting and once for the participant.